Looking up one project tag key in the Claude API works the same way for an archived key as for a key that has not been archived. The caller puts the key's ID in place of `{project_tag_key_id}` and sends a GET request, as shown below. The Claude API's beta organization reference lists this call under Apps with the name Get Project Tag Key.

```
GET /v1/organizations/apps/project_tag_keys/{project_tag_key_id}
```